**Error-handling practices for the Rust MCP client**

The Rust track of the Model Context Protocol (MCP) "Build an MCP client" tutorial recommends three error-handling habits. Add context to errors at the process, MCP and model API boundaries. When a tool call is rejected, send it back to Claude as a `tool_result` block with `is_error` set, so that every `tool_use` block (Claude's request to run a tool) gets an answer. Report an error in a single query without terminating the interactive session.